**Would it be safe to email a customer "you're approved!" whenever the Enterprise Frontier Safeguards status event arrives?**

No, because approval is only one reason that Anthropic sends `user_profile.program_status_updated`. The same webhook event also arrives, for example, when Anthropic withdraws approval, when one of the customer's features becomes `inactive`, or after you end Enterprise Frontier Safeguards (EFS) for that customer. Those are examples and not a complete list.

The event means only that the customer's EFS status might have changed, and one can arrive with no visible difference in the profile's `programs.efs` field (`Programs.Efs` in C# and Go). Retrieve the profile with `GET /v1/user_profiles/{id}`, compare `programs.efs` with what you last saw, and decide on the email from that.